Grant proposals run long, and a nonprofit's drafting tool waits for the whole text in one response. Some attempts end in HTTP 504 and others in HTTP 500, so the developer has filed them as two unrelated bugs.

Both can be the same problem. The Claude API returns 504 `timeout_error` when a request times out while processing. It also returns `timeout_error` with other status codes, for example a 500 when a request reaches the server's time limit before the response starts. Grouping failures by the `type` value in the `error` object, and not by status alone, shows which 500s are timeouts and which are `api_error`.

For long-running Messages API requests like these drafts, use the streaming Messages API, which sends the response as server-sent events. With streaming, an error can arrive after the 200 response, and the SDK doesn't retry it, so the tool must catch that case itself.